Get Plugin Marketplace, an endpoint of the Claude API's beta Plugins API for Claude Enterprise organizations, can be called with curl:

```bash
curl https://api.anthropic.com/v1/organizations/plugin_marketplaces/$MARKETPLACE_ID \
    -H 'anthropic-version: 2026-10-21' \
    -H "Authorization: Bearer $ANTHROPIC_API_KEY"
```

`$MARKETPLACE_ID` holds the ID, which is prefixed `marketplace_`. The key must be an Admin API key with `read:plugins` or `read:org_audit`, or a Compliance Access Key with `read:compliance_org_data` while the Compliance API is enabled. No beta header is sent here, so `anthropic-version` is required.